LetsBot's connector for Claude has five tools for organizing contacts on the LetsBot WhatsApp Business management platform. `pin_contact`, `archive_contact` and `block_contact` pin, archive or block a contact. The other two make assignments: `assign_label` assigns a label, and `assign_moderator` assigns a moderator.